**Limiting the Managed Agents MCP server to chosen agents**

Restricting a deployed MCP server to specific Claude Managed Agents involves three behaviours in the TypeScript quickstart `managed-agents/mcp-server-typescript`. Agents outside the chosen set are left out of `list_agents`; `get_agent` and `create_session` turn them down; and any tool given a `session_id` verifies, before acting, that the session belongs to a permitted agent. Each tool goes through this check and ID validation in `src/scope.ts`. The behaviours apply when a comma-separated list of agent IDs is set, which the README says to do before deploying, in `ALLOWED_AGENT_IDS`.